`endpoint_url`, a read-only String on the Anthropic Terraform provider's `anthropic_beta_telemetry_destination` data source, is the base URL of the destination's OTLP/HTTP endpoint, returned exactly as it was registered. It is a base and not the final address: at delivery time the API appends the per-signal path, such as `/v1/traces`. The exception is when the nested `traces.endpoint_url` is set, in which case no path is appended.

```hcl
output "base_url" {
  value = data.anthropic_beta_telemetry_destination.example.endpoint_url
}
```